**Q: How do I turn on PowerShell for Claude Code?**

Set the variable `CLAUDE_CODE_USE_POWERSHELL_TOOL` to `1`. That enables Claude Code's PowerShell tool, which lets Claude run PowerShell commands natively. You can set it in your environment as `CLAUDE_CODE_USE_POWERSHELL_TOOL=1`, or put it in the `env` block of `settings.json`:

```json
{
  "env": {
    "CLAUDE_CODE_USE_POWERSHELL_TOOL": "1"
  }
}
```

On Linux, macOS, and WSL, the variable isn't enough by itself: the tool requires PowerShell 7 or later, so `pwsh` must be installed and on your `PATH`. On Windows without Git Bash the tool is already enabled automatically.